**Worked example: an allowlist `urlPolicy` for the browser toolset**

In the Anthropic TypeScript SDK, the `urlPolicy(ctx, url)` option of the browser toolset (`browser_toolset_20260801`, in the beta helpers) checks each `navigate` call. Returning nothing allows the call, and throwing `ToolError` refuses it. Without the option, `navigate` goes unchecked. The `url` argument is the model's raw string, with no trimming, normalization or added scheme. The words `back`, `forward` and `reload` never reach the policy.

```ts
import { ToolError, type BetaURLPolicy } from '@anthropic-ai/sdk/helpers/beta/toolsets';

export function examplePolicy(allowedHosts: string[]): BetaURLPolicy {
  const hosts = allowedHosts.map((entry) => entry.trim().toLowerCase().replace(/\.$/, '')).filter(Boolean);
  return (_ctx, url) => {
    if (/[\s\x00-\x1f\x7f]/.test(url)) {
      throw new ToolError('blocked: the address contains whitespace or a control character');
    }
    const withScheme = /^[a-z][a-z0-9+.-]*:/i.test(url) ? url : `https://${url}`;
    const { protocol, hostname: host } = new URL(withScheme);
    const onAllowedHost = hosts.some((h) => host === h || host.endsWith('.' + h));
    if (!['http:', 'https:'].includes(protocol) || !onAllowedHost) {
      throw new ToolError(`blocked: ${url} is not on an allowed host`);
    }
  };
}
```

With `examplePolicy(['example.com'])`, the address `docs.example.com` gains `https://` and passes as a subdomain. An address starting with `' file:'` fails the first test, which exists because a browser or a `trim()` in the driver would drop the space before reading the scheme. An unparseable address makes `new URL()` throw, which also refuses. A bare `localhost:3000` is read as a scheme and refused.

This is an example, not a production policy. A production one parses addresses as a browser does and accounts for the many spellings of one host or IP address.

Even a thorough policy sees only the address the model requests, never a redirect, a subresource or a navigation begun by a page. The driver must intercept requests itself. Since the toolset does not expose the policy, save it with `this.policy = options.urlPolicy`, and run `await this.policy?.({}, url)` in the request handler; an unawaited async policy refuses nothing. Abort on any exception, and report a refused page-started navigation as a `{ type: 'navigation_refused' }` state change.